**Staircase walk geometry: entry cell, floor and boundary**

A staircase walk searches Claude model tiers and effort levels for the cheapest acceptable configuration. It requires a quality floor, a minimum eval result registered before searching begins. Rows hold model tiers ordered by capability, and columns hold effort notches running from low to high. Because quality rises, weakly, along both axes, cells that clear the floor form an upper-right region. The walk enters at the top-left cell and moves monotonically along that region's lower-left boundary, near which the cheapest passing cell sits.